**The built-in `github` server in Claude Desktop's `managedMcpServers`**

`github` is a built-in server that Claude Desktop v1.25927.0 (2026-08-04) added to the `managedMcpServers` configuration key. To use it, an administrator sets `server` to `github` and supplies their own GitHub OAuth app client ID, with the device flow enabled. Three subfields came with it. `host` points the connector at a GitHub Enterprise Server instance, `toolsets` chooses which toolsets load, and `readOnly` offers read tools only.